A `400` error tied to the Claude API's `anthropic-beta` header, which enables experimental features, has two possible causes. One is an invalid beta name. The other is a beta that your organization doesn't have access to. Both cases return the `400` status, so the status code alone doesn't establish that the name was misspelled. A valid name still fails if the organization making the request lacks access to that beta.